**The Zoom plugin for Claude has an examples folder with working flows, so I've been treating it as the definitive place for Users API paths. That's what it's for, isn't it?**

No. The Zoom plugin's Users API reference (`skills/rest-api/references/users.md` in Anthropic's knowledge-work-plugins repository) says to use `../examples/` "for orchestration patterns, not as the canonical source of path names." Path names belong to the reference file itself, which is meant for endpoint discovery and inventory. Its methods and paths are generated from the official Zoom API Hub `paths` object. In practice, look up the method and path in `users.md`, then turn to the examples folder to see how calls are orchestrated.